A developer of a recipe-planning assistant on Claude Managed Agents comes back to last month's test runs and finds the conversation transcripts still there. He had assumed they would disappear once each run ended, and he asks whether the grocery-service tokens in his vaults, the per-user credential collections, sit under some no-storage mode.

Sessions are stateful resources, and their transcripts persist until he deletes them. If he wants old test runs gone, his own cleanup has to do the deleting.

As for the no-storage mode, vaults are not eligible for zero data retention (ZDR). A single exception exists: self-hosted Managed Agents under Legacy ZDR. Unless his setup is that one, he should plan on vaults being outside ZDR. Vaults are in beta and require the `managed-agents-2026-04-01` header.